**Reading `stop_reason: "max_tokens"` alongside a response full of thinking**

When a Claude API response from Claude Sonnet 5 carries `stop_reason: "max_tokens"`, consists almost entirely of thinking, and ends with a truncated answer, the output budget was too tight. On long tasks, adaptive thinking can claim a large share of `max_tokens`, the hard limit covering thinking and response text. Either of two changes resolves it: increase `max_tokens`, or reduce the effort level to `medium`. Requests at `high`, `xhigh` or `max` effort should keep headroom for thinking and tool calls.